**Reporting usage and cost by project and project tag**

The Usage and Cost Analytics API on Claude Platform can split a report by project or by project tag. A project tag is a key and value pair, such as `cost_code` with the value `CC-4410`. The feature is in beta under the beta header `analytics-usage-cost-2026-08-24`, and the usage endpoint and the cost endpoint accept the same parameters for it.

Grouping decides what each row of the report represents, and filtering decides which usage the report includes. Projects and project tags each have a form for both operations:

| Goal | URL parameter |
| --- | --- |
| A row per project | `group_by[]=claude_project_id` |
| A row per value of a tag | `group_by[]=tags.claude_project[cost_code]` |
| Named projects only | `claude_project_ids[]=claude_proj_...` |
| Usage with a given tag value only | `tags[claude_project][cost_code][]=CC-4410` |

The two tag forms are easy to confuse. When the tag is a group-by value, the text begins with `tags.`, and when it is a filter, the parameter begins with `tags[`. In both, `cost_code` and `CC-4410` stand for your own key and value, while `claude_project` is fixed text. A cURL command needs the `-g` option to send the brackets as written.

IDs for the project filter are available in the `claude_project_id` field of a report row. An upgraded project can have more than one ID, so the filter needs a separate entry for each of them.

The choice between the operations also decides which limits apply. Grouping by project, by project tag, or by both brings limits on the time range and the number of grouped tags, and breaking one produces a `400` error. A request that only filters by project or project tag isn't subject to those grouping limits.